**A restricted-model notice that starts with a subagent, skill, or command name**

Claude Code's restricted-model notice says that a model `is restricted by your organization's settings` and names a replacement. When the notice begins with the name of a subagent, skill, or command, its scope is narrow: only that subagent, skill, or command runs on the replacement model. The session keeps its own model. Removing or updating the `model` value in that item's frontmatter stops the notice from recurring.